**`claude plugin install` with only the plugin's name can't find a newly published plugin. Does Claude Code fetch the latest catalog first?**

Not with a bare name. In your shell, `claude plugin install` given `name` alone refreshes nothing and reads the catalogs already cached on your machine, so a plugin added since the last refresh won't be in them. Inside a session, `/plugin install` with `name` alone does a little more: it looks in the cached catalogs first, and only after that lookup misses does it refresh, and then only marketplaces with auto-update on. Using `name@marketplace` with either command normally refreshes the named marketplace before the lookup.